# Upgrading an MCP Streamable HTTP implementation to revision 2026-07-28

Streamable HTTP has been a Model Context Protocol (MCP) transport since protocol version 2025-03-26, when it took the place of HTTP+SSE from version 2024-11-05. An implementation written for an earlier Streamable HTTP version needs checking against revision 2026-07-28, which changed the transport's behavior.

**Find uses of GET streams and sessions.** Revision 2026-07-28 removed the GET stream endpoint and also removed protocol-level sessions. These two removals are part of the revision's changes, and client authors are responsible for handling backwards compatibility correctly.

**Move server-initiated requests into results.** In versions `2025-03-26` through `2025-11-25`, a server could send its own JSON-RPC requests to the client over a Server-Sent Events (SSE) stream. Under 2026-07-28 it must not send independent requests on a response stream, and these interactions are not delivered as separate requests on any other stream either. When the server needs sampling, elicitation or list-roots from the client, it embeds them as input requests inside an `InputRequiredResult`. This pattern is named Multi Round-Trip Requests (MRTR) and comes from SEP-2322.

**Use `subscriptions/listen` for change notifications.** A client that wants long-lived notifications sends a `subscriptions/listen` request. The response is an SSE stream that remains open and carries the change notifications the client opted in to.

**Do not rely on stream resumption.** Resuming an SSE stream with `Last-Event-ID` is not supported in revision 2026-07-28, so neither side should be designed around picking up a stream through that mechanism.